**`product_surface` and the October 5, 2026 Google values**

`product_surface` is taken from a local session's most recent activity, so the Compliance API (Claude Enterprise) can report a different value for the same session later. The API started recording `office_agents/google_docs`, `office_agents/google_sheets`, and `office_agents/google_slides` on October 5, 2026. A Google add-in session whose latest activity fell on or before that date can show plain `office_agents`. Once the user works in that session again, it changes to the matching Google value.